**Q: How long is the ranked list from lead-triage? What's on it?**

A: The length depends on volume. The lead-triage skill in Anthropic's small-business plugin sorts leads by composite score, highest first, and then sizes the list:

- 10 or fewer leads: show all
- 11–30 leads: show the top 5
- More than 30 leads: show the top 8

Each entry gives the name, company, score, a one-paragraph talking point and a summary of the last activity. If all of a lead's engagement signals are more than 30 days old, the skill has Claude add a flag: *"Engagement signals are stale — approach as cold outreach."*